**Passing trace files to the analyzer subagent**

The analyzer subagent proposes changes while hill-climbing a Claude-powered app, and it may read only train-split transcripts. It is never handed the whole `traces/` directory, because the eval runner writes a trace for every case, test cases included. Instead it receives the previous round's exact paths of this form, limited to those whose `<id>` is in `_state.json.train_ids`:

```
vN/traces/<id>_rep<k>.json
```

Copying those files to a scratch directory is an alternative. The analyzer is also told not to read anything else under `traces/`.